# Troubleshooting: a Claude Code mod shows dimmed text instead of a picture in iTerm2

**Symptom.** A mod draws an `Image` element, but iTerm2 displays gray words where the picture belongs. Those words are the element's `alt` text.

**Cause 1: a version is too old.** iTerm2 draws an `Image` from version 3.5, and only with Claude Code v2.1.305 or later. The other supported terminals are kitty 0.28 or later and Ghostty.

**Cause 2: fullscreen rendering is off, or full repaint is on.** In iTerm2 the picture appears only under fullscreen rendering, and it doesn't appear while `CLAUDE_CODE_ALT_SCREEN_FULL_REPAINT` is set to `1`. Enter `/tui fullscreen` at the Claude Code prompt and keep that variable unset.

**Cause 3: the mod passes a file path.** A path in `source.file` produces only the `alt` text in iTerm2, and the same is true in tmux and the Desktop app. The mod has to supply base64 data in `source.png` or `source.rgba`.

**Cause 4: tmux was started with `-CC`.** For tmux inside iTerm2, tmux must run without `-CC`. Fullscreen rendering must be on and `CLAUDE_CODE_ALT_SCREEN_FULL_REPAINT` unset there too.

**Cause 5: the tmux window exceeds the iTerm2 window.** Run this check in the tmux window where Claude Code runs:

```bash
tmux display-message -p '#{window_bigger}'
```

An output of `1` means the tmux window is too big. Make it fit within the iTerm2 window and restart Claude Code.

Causes 4 and 5 come on top of the general tmux requirements, which include Claude Code v2.1.310 or later, tmux 3.3 or later, and the `focus-events` and `allow-passthrough` options set to `on`.